**Did I sequence our EFS launch correctly?**

*My draft for one Enterprise Frontier Safeguards profile across our app on Claude Platform: send test requests, request approval, go live. Good?*

The tests are too early, and some steps are missing. For a whole-application user profile under Enterprise Frontier Safeguards (EFS), work in this order:

1. Set up your organization if you haven't yet, using the Claude Console for the workspace step.
2. Get one user profile approved for your whole application.
3. Send its ID in the `anthropic-user-profile-id` header on every request, through the workspace with EFS on.
4. Verify with test requests before real traffic, checking that new objects appear in your bucket.

Verification belongs after the approval, so move your test requests behind it.